**How big is the Helix GenoSphere dataset, and what's in it?**

The Claude marketplace listing for the Helix GenoSphere plugin describes Helix GenoSphere™ as a research clinico-genomic dataset, meaning one that combines clinical and genomic information, with more than 500,000 exome-sequenced participants. Those participants have linked longitudinal EHR data, that is, electronic health records that follow them over time. The listing also calls the dataset "growing," so the figure of more than 500,000 is a lower bound given in the listing and not a fixed total. The plugin makes this dataset available for querying directly in Claude.